Parents using a music school's chat assistant type things like "cancel Friday's violin lesson and let the teacher know." Claude produces a polite cancellation message, but the lesson stays on the calendar and the teacher's inbox stays empty.

Text alone can describe an action with side effects; only a tool can perform it. Sending an email, writing a file and updating a record all fall in this class. On the Claude API, the developer defines user-defined tools, one for cancelling a lesson and one for emailing staff, and lists them in the request's `tools` array. Claude never runs anything on its own. It returns `stop_reason: "tool_use"` with `tool_use` blocks that name the tool and its arguments. The school's code updates the calendar, sends the message, and reports each outcome in a `tool_result` block so that Claude can continue.